**Why plain `docker compose ps` shows a different project after a no-gap change**

An operator who has just finished a no-gap change to an MCP tunnel in Claude Enterprise on Docker Compose will find that the install runs under a new project name. The procedure replaces one Compose project with another, and the name moves from a shell variable into the `.env` file.

It begins with two assignments, made in the install's deployment directory:

```bash
OLD=$(docker compose config | sed -n 's/^name: //p'); NEW=mcp-tunnel-$(date +%s)
```

The first takes the value on the `name: ` line of the `docker compose config` output, which is the project already running. The second builds the second project's name from the `mcp-tunnel-` prefix and the output of `date +%s`. While both projects exist, the commands select one of them with `-p`.

The handover waits until the new project has passed its proxy, tunnel client and tool-call checks. A single chain in the same shell then completes it:

```bash
docker compose -p "${OLD:?}" stop tunnel-client && docker compose -p "${OLD:?}" down &&
  sed -i."${NEW:?}" '/^COMPOSE_PROJECT_NAME=/d' .env && rm ".env.$NEW" &&
  printf '\nCOMPOSE_PROJECT_NAME=%s\n' "$NEW" >> .env && unset OLD NEW
```

The old tunnel client stops first, and its project is removed after it. Any earlier `COMPOSE_PROJECT_NAME` line is deleted from `.env`, a line with the new name is appended, and both variables are cleared.

Afterward the first project no longer exists, the shell holds neither `OLD` nor `NEW`, and `.env` is where the name is recorded. Running `docker compose ps` with no `-p` flag lists the new project's containers.